Plant-care reminders go out every Sunday from a Python script that asks the Claude API to personalise each message. The hobbyist who wrote it wants different handling for "I am sending too fast" and "the service is swamped", without adding a separate handler for each. In the Claude API Python SDK, one clause for `anthropic.APIStatusError`, the exception for non-2xx HTTP responses, can do both by reading `e.type`, the API's error type name:

```python
try:
    msg = client.messages.create(...)
except anthropic.APIStatusError as e:
    if e.type == "rate_limit_error":
        ...  # handle rate limiting
    elif e.type == "overloaded_error":
        ...  # handle overload
```

The first branch covers a 429 and the second a 529. Both are retryable, except a 429 caused by a monthly spend cap. A network failure before any response raises `anthropic.APIConnectionError`, which this clause does not catch.